**On native Windows, `resolveSettings()` in the TypeScript Agent SDK launches `reg.exe`. My app can already read the registry itself. Can I hand over the values?**

Yes, on Agent SDK v0.3.345 or later, with `options.readRegistryPolicy`. It is a synchronous function of type `() => { hklm: string | null; hkcu: string | null } | undefined`. For each hive, return the string stored in the policy registry value named `Settings`, or `null` if that hive has no value. The SDK then doesn't start `reg.exe`.

```typescript
import { resolveSettings } from "@anthropic-ai/claude-agent-sdk";

async function resolveWith(hklm: string | null, hkcu: string | null) {
  return resolveSettings({
    readRegistryPolicy: () => ({ hklm, hkcu }),
  });
}
```

If your function returns `undefined` or throws, the SDK falls back to starting `reg.exe`. `resolveSettings()` is alpha, so its API may change.